A developer who wants to connect software to Zoom Mail has two routes. Email operations performed from a server go through the Zoom Mail REST API. Add-ons that run within the Zoom client, called mail plugins, are built on the Zoom Apps SDK. No separate "ZMail JS SDK" package is available, a warning given in `zmail-sdk.md`, the Zoom Mail reference inside the zoom-apps-sdk skill of the partner-built Zoom plugin for Claude in the anthropics/knowledge-work-plugins repository on GitHub.